# Worked example: reading the Compliance API's user preferences path

A developer comes across the following line in code that calls Anthropic's Compliance API and wants to know what it does:

```
GET /v1/compliance/organizations/{org_uuid}/user_preferences
```

Reading from left to right answers most of the question. The method is GET. The opening segments, `/v1/compliance`, place the call in the Compliance API. Next comes `organizations/{org_uuid}`, which points the request at an organization, with `{org_uuid}` standing in for the value that the caller supplies. The last segment, `user_preferences`, names what is being requested. Taken together, the call lists the personal preferences of that organization's members.

Two things cannot be read from the path. One is the release stage: the endpoint is in beta, although the word appears nowhere in the URL. The other is the type of the reply, which is the `UserPreferenceListResponse` object. That object holds the personal preferences that a member of the organization has written in their settings.

The developer can now annotate the line accurately: it is a beta Compliance API call that lists members' personal preferences for the organization given by `{org_uuid}`, and its response type is `UserPreferenceListResponse`.